Message Batch request spans are the `anthropic.messages.create` OpenTelemetry spans that the Claude API emits as it processes the requests in a batch. A large batch can send many of them. If the destination that receives the spans can't keep up, the API drops these batch request spans before it drops the spans for other requests.